An engineering team that builds warehouse inventory software wants a coding helper defined beside the rest of its Terraform infrastructure. The helper should work without searching or fetching from the web.

The Anthropic Terraform provider, which is in beta, declares a Claude Managed Agents agent with the `anthropic_beta_agent` resource. This one runs on `claude-opus-5-6` and switches off both web tools:

```hcl
resource "anthropic_beta_agent" "assistant" {
  name  = "Coding Assistant"
  model = { id = "claude-opus-5-6" }
  tools = [{
    agent_toolset_20260401 = {
      default_config = { permission_policy = { auto = {} } }
      configs = [
        { web_fetch = { enabled = false } },
        { web_search = { enabled = false } },
      ]
    }
  }]
}
```

The toolset's default permission policy is `auto`. With that policy a tool call can pause until the client approves or denies it, so the team's application has to be ready to give that answer.